After a marathon, a race-results service asks Claude to write a personal recap for every finisher, with a great many requests in flight together. The Python code is already asynchronous, and the developer wants to know whether the layer that carries the requests can be exchanged for one suited to that load.

It can. For high-concurrency async workloads, the Anthropic Python SDK supports an aiohttp backend in place of the default httpx2 backend. The optional extra is installed first:

```bash
pip install "anthropic[aiohttp]"
```

Then `DefaultAioHttpClient` is imported and passed as `http_client` to `AsyncAnthropic`, the SDK's async Claude API client:

```python
from anthropic import AsyncAnthropic, DefaultAioHttpClient

async with AsyncAnthropic(http_client=DefaultAioHttpClient()) as client:
    ...
```

Both steps are needed, because an `AsyncAnthropic` client built without that argument uses httpx2.